An on-call engineer at a food delivery startup watches the link between Claude and a courier-scheduling server. Her home-made runbook says to rotate credentials whenever a log line contains the word "authentication", and tonight one does.

The component is the tunnel client for MCP tunnels in Claude Enterprise. Two of its messages call for waiting: `HTTP 503 Service Unavailable` and `authentication service unavailable`. For either one, she lets the tunnel client retry. A new token doesn't help, so the rotation step in her runbook shouldn't fire on these lines.

Replacing the connect token is the response to a different message, `HTTP 401 Unauthorized`, after checking the token's status on the tunnel's page. Her runbook can match the exact strings to tell the two cases apart.